Skipping Claude's reasoning step on a single Messages API request comes down to one setting, but the right value is not the same everywhere. Some models accept `"disabled"`, Claude Sonnet 5.5 accepts `"between_tools"` (at `high` effort or lower), and other models accept neither and cannot have thinking turned off. The accepted value goes in `thinking.type`, and it must be the only field in the `thinking` object. A Python SDK call to Claude Sonnet 5.5 therefore passes:

```python
thinking={"type": "between_tools"}
```